**One of our Claude Tag Bundle credentials shows `read_only` as true. I'm guessing that means I edit it in claude.ai?**

That's correct. When a Claude Tag Bundle credential has its `read_only` field set to true, claude.ai is where it is changed. The beta organization API has an Update Bundle Credential endpoint for changing a Bundle's credentials, `POST /v1/organizations/claude_tag/bundles/{bundle_id}/credentials/{credential_id}`, but a read-only credential is edited in claude.ai instead. Checking the value of `read_only` before you plan an edit tells you whether the change belongs there.